**Is reporting spend by project generally available now?**

*I've been telling my team that breaking down Claude usage by project is a stable part of the API, with nothing extra to send. Am I right? I call it through the `ant` CLI.*

Not yet. In the Usage and Cost Analytics API, grouping and filtering reports by project and by project tag is a beta feature, and its beta header is `analytics-usage-cost-2026-08-24`. Since you go through the `ant` CLI, confirm that you have its latest version as the first troubleshooting step whenever one of these reports fails or looks wrong. Teammates who call the API through one of the client SDKs should do the same and move to the latest SDK version before they look at request parameters or rows.